**My review file for our Claude app's eval inputs is one giant table with full prompts crammed into cells. Is there a better structure?**

Split the markdown file into two parts. The first is an overview table with `id`, `tags`, `expected` and the path of any attached file. The second is one section per case, holding the input text in a fenced block:

````markdown
| id | tags | expected | file |
|---|---|---|---|
| c01 | billing | route to billing | files/c01.pdf |

## c01
```
The attached invoice shows the wrong plan.
```
````

Make each fence longer than any run of backticks in that case's text, so that a line of backticks in a case cannot close the block.